Before a SQL-writing assistant's team compares four Claude API configurations, their manager asks what has to be built and what the test will cost.

The tooling is a runner: a script that sends a frozen set of inputs through one configuration, records each output together with `response.usage`, and reports pass rate and cost per task. One invocation covers one configuration, and a sweep is a loop over the configurations.

These runs are real API spend, estimated as inputs × configs × baseline cost per task. With 30 frozen questions, four configurations and a baseline of $0.05 per task, one pass comes to 30 × 4 × $0.05 = $6. Because trials are repeated, the plan should list total expected runs and cost. Once that budget is approved, individual runs inside it need no fresh approval.